A newly appointed chief operating officer at a pet supplies chain has been handed the job of bringing AI into the business. Six department heads each want their own project funded first, and he needs to know what order to do things in.

Anthropic sets out a three-step order in "The enterprise AI transformation guide for retail":

1. Lay your foundation with stakeholder alignment and governance
2. Launch strategic pilots designed for quick, impactful wins
3. Scale what works while building organizational capability

Under Anthropic's structured approach, his first task is to get those department heads aligned and to settle governance before any project starts. Pilots, meaning limited trial projects, come second and are designed to deliver wins that are both quick and impactful. Expansion comes third, applies to what has worked, and happens alongside growth in the organization's own capability.